Rosa owns a neighborhood bakery. On the second of April she wants to know how March went and whether her books are clean enough to hand to her accountant. That takes both a summary of the month and the individual entries behind it.

The month-end-prep skill in Anthropic's small-business plugin (in the GitHub repository anthropics/knowledge-work-plugins) covers both needs. Its QuickBooks reconciliation reference tells Claude to pull two reports for the target month. The first is the Profit and Loss report, which supplies totals such as revenue, gross profit and net income. The second is the Transaction List by Date report, or an equivalent transaction register, which lists March line by line so that uncategorized entries and duplicates can be found. The plugin does not provide financial or tax advice, so Rosa, and where appropriate a qualified professional, should review the output before using it.